**Q: What's inside `poll_status` on `anthropic_federation_issuer`?**

That block of the Anthropic Terraform provider's data source reports on Anthropic's polling of the issuer's JWKS (JSON Web Key Set) through three read-only fields:

- `consecutive_failures` (Number) counts consecutive fetch failures since the last success.
- `last_fetched_at` (String) is when the last successful fetch completed.
- `next_poll_at` (String) is when the next fetch is scheduled, and it is null if polling is paused.

```hcl
data "anthropic_federation_issuer" "example" {
  federation_issuer_id = var.federation_issuer_id
}

output "issuer_poll_status" {
  value = data.anthropic_federation_issuer.example.poll_status
}
```

The whole block is typically null for inline-key issuers, which have no polling.